**The EKS cluster OIDC issuer URL**

An EKS cluster's OIDC issuer URL is unique to that cluster and looks like `https://oidc.eks.us-west-2.amazonaws.com/id/6FA42E7BFDE8549CB...`. On the projected-token path of Workload Identity Federation for the Claude API, this URL is registered with Anthropic as the federation issuer, since the cluster's issuer signs the pod's token. The AWS CLI retrieves it:

```bash
aws eks describe-cluster \
  --name <cluster-name> \
  --query "cluster.identity.oidc.issuer" \
  --output text
```